"How Datadog built a 'universal machine tool' for Claude Code" is an article published on claude.com, written by Michael Segner and dated July 21, 2026. It describes a way of working at Datadog in which an AI agent writes specifications and hands them to a deterministic kernel, called Temper. In this arrangement the agent does not write the application code directly.